An admin dashboard built by Ingrid, a front-end developer at a staffing agency, shows files attached to Claude chats in date order. It crashes on certain rows when it tries to shorten the file's name for display.

The data comes from the Claude Compliance API's Get file metadata endpoint (`GET /v1/compliance/apps/chats/files/{claude_file_id}`). In that response, `filename` is the display name of the file if one is set, and null otherwise, so code that assumes a string fails on unnamed files. Ingrid adds a null check and shows the `id` value when there is no name.

For sorting she uses `created_at`, the file creation timestamp. It is a string in date-time format, for example `"2024-01-15T10:30:00Z"`, and unlike `filename` it is not typed as nullable.